`more-gohighlevel-tools` is the skill in the Email Marketing for GoHighLevel plugin that works outside email campaigns. It reads or changes any other part of GoHighLevel and shows everything MakeBox can do there. According to its description in the Claude marketplace listing, it should be used when no other installed skill fits.